**Q: I'm fairly new to this. I put a Zoom meeting inside my React app using the Meeting SDK, and the page gets sluggish. Are there a couple of concrete things in my own code I should look at?**

Two practical checks come from the Meeting SDK web performance reference in the Zoom plugin of Anthropic's knowledge-work-plugins repository. First, confirm that the meeting container is not constantly re-rendering. The reference names React state loops around the Zoom root, the element where the meeting is mounted, as the kind of cause to look for. Second, check for global CSS resets that impact layout and cause expensive reflows, which are the browser's recalculations of page layout. Both checks concern the page surrounding the meeting.